Say your Kubernetes deployment of self-hosted Claude Managed Agents has three environments. An upgrade then needs three passes of the same commands, and the namespace that follows `-n` is the one value you edit between passes. Do them after sessions have finished and before you stop the servers.

```bash
kubectl -n cma scale deployment cma-dispatcher --replicas=0
kubectl -n cma wait --for=delete pod -l anthropic.com/role=dispatcher \
  --field-selector=status.phase=Running --timeout=2m
kubectl -n cma delete pod -l anthropic.com/role=sandbox
```

The last line ends the sandbox pods. The first two stop the component that manages sandboxes, the dispatcher, whose Deployment is `cma-dispatcher`.